A gym franchise's class booking tool records where each call came from by reading `X-Real-IP`, and it also looks for a session cookie. Both work on the office network. For calls from Claude, both headers are missing.

Those calls arrive through an MCP tunnel in Claude Enterprise, whose proxy sits in front of the Model Context Protocol (MCP) server. The proxy removes `Cookie`, `Forwarded`, `X-Forwarded-*`, `X-Real-IP`, and similar request headers. It doesn't substitute anything either: it adds no forwarding headers of its own.

So the booking server can't depend on any of those headers for tunneled requests. One common dependency has a direct fix. If the server builds its public URL from forwarding headers or from `Host`, set the tunnel hostname in the server's configuration.